**Implementing SSO and provisioning together in Claude or Claude Console**

Single sign-on (SSO) and provisioning features should be implemented at the same time, if possible, when a Claude or Claude Console organization sets up SSO. Provisioning is the way users are brought into the organization, and the methods are invite only, JIT and SCIM. Team plans, Enterprise plans and Console organizations can use invite only and JIT. SCIM is limited to Enterprise plan organizations and eligible Console organizations, and a Console organization merged with a Team plan's parent organization does not have it.